Anton Osika, CEO and co-founder of the app-building startup Lovable, rejects one description of his company: "We're not in the business of code generation." In Anthropic's customer case study on Lovable, he says the business is instead about "unlocking new economies and empowering every human out there who wants to create something." He adds that Lovable takes something super complex and tries to make it seem very simple.